**Nesting CLI spans under an application's distributed trace**

An application that already records a distributed trace can have spans from the Claude Code CLI subprocess appear as children of that trace. The Claude Agent SDK for TypeScript achieves this by passing along whatever trace context is active in the caller to the subprocess. Release 0.2.113 introduced the capability under the name OpenTelemetry trace context propagation.